The first prototype of a garden-center advice line has one request in it: open a conversation with Claude Managed Agents and hand over the model, the prompt about plant care and the tools all at once. That request has the order wrong.

A Managed Agents session needs the ID of an agent that already exists, with no exceptions. The agent is the persisted configuration, and `model`, `system`, `tools`, `mcp_servers` and `skills` are top-level fields of the call that creates it. The session is one run that refers to that configuration.

1. `POST /v1/agents` with the model, the plant-care prompt and the tools. Keep the returned ID.
2. `POST /v1/sessions` with `agent: "agent_abc123"`, using the stored ID.

If no agent exists yet, creating one is step zero, before any session code is written.